**Q: Product wants a "see how Claude got there" expandable panel in our chat app, which runs on Claude Managed Agents. I spotted `agent.thinking` among the session events. Will that fill the panel?**

It won't. The `agent.thinking` event in a Managed Agents session signals progress and carries no thinking text, so your app has no reasoning to read from it or to put in a panel.

The event suits a progress indicator. When one arrives, you can show a spinner or a "Thinking…" label so that users know the agent is still working.

No agent setting adds text to the event through the thinking configuration, either. On the Messages API, `display` sits inside the `thinking` field, and a Managed Agents agent has no `thinking` field. Managed Agents sets the thinking configuration for you.